Priya wants a picture of test flakiness inside Claude Code: one colored square per test file per day. Her first draft of the mod nests a separate container for every square, and the tree is getting unwieldy.

For a heat map, a sparkline, or a game board in the terminal, a Claude Code mod should draw a single `Raster`, the element for a grid of colored cells, and avoid one `Box` per cell. `Raster` exists only in the terminal. Her `ui.render` hook therefore checks `e.surface` and returns `Text` for every other app:

```javascript
const { Box, Text, Raster } = $.ui.resolve(e)
if (e.surface !== 'terminal') {
  return Text({ children: ['The heat map needs the terminal.'] })
}
```

Below that check, the hook returns a `Box` holding the one `Raster`. Teammates on the Desktop app or VS Code read the sentence, and terminal users get the grid.